A support chat that should resume after a server restart needs its messages saved by the application. The server-side message thread (beta) on the Claude Messages API cannot serve as that record, because it expires 5 minutes after its last request and no API exists to read it. The SDK offers no durable copy either: memory is the only place where the conversation is held by the thread helper in Anthropic's SDKs.